The Claude for Government Web import lets each user copy their own conversations and projects from the retired web app into Claude Desktop connected to Claude for Government. It works because Anthropic still keeps the conversations, projects, and files from Claude for Government Web for this purpose. Users can no longer open the web app itself, but the import remains available to run.